**Does the order of tools in `tools/list` matter? Mine comes back shuffled each time.**

It matters, and you should fix it. Model Context Protocol (MCP) version 2026-07-28 says servers SHOULD return tools in a deterministic order, meaning that repeated requests produce the same ordering as long as the underlying set of tools has not changed. There are two benefits. Clients can cache the tool list reliably when it comes back the same way every time. LLM prompt cache hit rates also improve when those tools are included in the model's context. This is a SHOULD-level recommendation, and it concerns requests made while the set of tools stays the same.